Priya, an HR coordinator, built an onboarding-checklist skill together with Claude and saved it in October 2026. Her company is on the Claude Enterprise plan, and she has heard that skills now get checked for misuse. She wants to know whether hers was checked, and whether it is about to stop working.

The check is skill and plugin security scanning, and her saved version falls outside it. Skills created with Claude and saved before November 13, 2026 aren't covered by the organization's scan. They keep working, so Priya can go on using her checklist skill.

The exception applies to that version only: the next version is scanned. Once she revises the skill, the update can't be used until its scan passes or ends in a warning, which usually takes 1–2 minutes. If the skill says the previous version is still available, she keeps using that one meanwhile.